**Q: I looked for an `:admin` version of the scope for rotating a Zoom Marketplace app's client secret and came up empty. Is it true only the plain one is listed?**

Yes, that matches the granular OAuth scopes reference (`granular-scopes.md`) in the Zoom plugin from Anthropic's knowledge-work-plugins repository. "Rotate client secret" in the Marketplace App API appears with a single scope, `marketplace:update:client_secret`, which has no `:admin` suffix. One other endpoint in the Marketplace App table is listed the same way: "Send app notifications" shows only `marketplace:write:notifications`. Many neighbouring endpoints look different, showing either an `:admin` scope alone, like `marketplace:read:list_apps:admin` for listing apps, or both forms together.